**I'm new to all this. Once I add the MongoDB (Self-Managed MCP) plugin to Claude, what would I actually use it for?**

The plugin's Claude marketplace listing names four uses: exploring data, managing collections, optimizing queries, and generating reliable code with MongoDB best practices. These are the listing's own claims about MongoDB (Self-Managed MCP). The work happens against a MongoDB deployment that the plugin reaches through a self-managed MongoDB MCP Server and your connection string. Some of the included skills match these uses closely. For example, `mongodb-query-optimizer` helps with query optimization and indexing, and `mongodb-natural-language-querying` generates read-only queries or aggregation pipelines from natural language.